**The 12-hour limit on waiting for another session**

Twelve hours is how long Claude Code holds a request for another local session to report that it has gone idle (ended a turn with an empty queue) or exited. Once that time passes with no report, the request is discarded and Claude is informed, which keeps it from waiting for something that won't come. The limit applies to idle notice subscriptions, the ones Claude makes through the `notify_when_idle` input of `SendMessage` when both sessions run v2.1.236 or later.